**Typed requests stay open-ended**

As long as customers can word their own requests to Claude, they're the ones telling it what to do, and a system prompt added by your product doesn't alter that. Compare an interface in which customers can only click a button, pick an option, or supply content while the developer is the sole author of what Claude is told. In Claude Platform's promptable/non-promptable classification, the first design has open-ended instructions and the second has limited instructions.